**Claude Code says the disk is full and nothing ran, but gives no path. Which volume do I clean?**

You are seeing the wording used before v2.1.309, which named no directory:

```text
The command was not started: this computer's disk is full (ENOSPC), so the file that captures command output could not be created. Nothing ran.
```

A variant has `(EDQUOT)` in place of `(ENOSPC)`. The file in question is the one Claude Code creates under its temporary directory to capture a command's output. Look at the volume that holds your system temp directory, such as `/tmp`, or the one holding the directory you set in `CLAUDE_CODE_TMPDIR`. Make room there, then have Claude run the command again.